**I heard Code with Claude bans motorized devices. Does that rule out my accessibility mobility device?**

It does not. The Code with Claude Code of Conduct prohibits bicycles, skateboards, skates and motorized recreational devices, but it states that accessibility mobility devices are permitted. Other prohibited items include signs, banners, flags, handouts or materials intended for demonstration or distribution; adhesives such as glue; and handcuffs, zip ties, chains or other restraint-type items. Megaphones, portable speakers, horns, whistles and other noise-making devices are banned as well, along with drones or unmanned aircraft, inflatable items such as balloons or beach balls, and clothing or items displaying offensive language or images.